**Q: How do I work out which Claude features I get on Claude Models on Google Cloud (Anthropic managed)? I can't find it next to Bedrock, Vertex and Foundry in availability comparisons.**

Use the first-party Claude API as your baseline. On this Anthropic-operated platform, a feature's availability matches the Claude API unless it is one of a specific set of exceptions. Don't borrow the Vertex AI status, which describes Google's platform.

The features with their own status here are OpenTelemetry API-span tracing destinations, fast mode, thinking block-binding controls, per-message `effort`, Managed Agents webhooks, MCP tunnels, computer use, self-hosted sandboxes, server-side `fallbacks`, fine-grained tool streaming, `inference_geo` and user profiles. An exception isn't always a missing feature: MCP tunnels are unsupported, but user profiles work with conditions, and fast mode depends on the model.